A sales director likes the weekly plan that Claude built from his Outlook calendar and inbox, but it spills across pages, uses a font he dislikes and doesn't say who will be in each meeting. He is about to fix it by hand in his word processor.

A follow-up prompt in the same Claude conversation handles this. Claude can restructure the document it created, making it more compact, more detailed or differently styled. He writes: "Refine the output to have tighter spacing so more content fits on one page. Change the font and use Arial instead of Times New Roman. For each meeting, add who's attending and their email address." One message can mix layout changes, like spacing and font, with content additions, like attendees and their addresses.